**The `redacted` content block in Managed Agents advisor events**

`{"type": "redacted"}` is a placeholder content block in Claude Managed Agents (beta header `managed-agents-2026-04-01`). It appears when Anthropic's policy withholds the output of an advisor model, the stronger model that an agent consults mid-turn. The event that delivers the advice then carries this content instead of text:

```json
[{"type": "redacted"}]
```

Each consultation runs as its own short-lived thread, and the `agent.message` events on that advisor thread are placeholders as well.